Omar is writing a setup checklist for two business units, one on Datadog's US5 site and one on the EU site, both of which want Claude to read their monitoring data. He expects to write two different lists of what to gather.

One list is enough. In Claude Tag's connect form, every Datadog entry asks for the same fields:

- **Claude's API key**: the API key from Datadog.
- **Claude's application key**: the Application key from Datadog. It's optional in the form, but Claude needs it to read metrics, monitors, and dashboards.
- **Allowed websites**: preset to the entry's API host.

What differs is the entry selected and its preset host: `api.us5.datadoghq.com` for **Datadog (US5)** and `api.datadoghq.eu` for **Datadog (EU)**. Each unit supplies keys from its own site, since a key only works there.